**Q: How does the k12-check-for-understanding skill decide whether a wrong-answer option passes, and what happens with open-ended items that have no options?**

Under Gate B of this skill from Anthropic's anthropics/k12-teacher-skills repository, Claude takes each row of the interpretation guide, applies the error it names to the quantities in the stem (question text), and states which choice results. Producing that row's own choice passes. Producing a different choice fails: Claude fixes whichever is mistaken, the choice or the row's claim, then checks the row it lands on instead. If the error can't be applied to the stem, the distractor isn't reachable and is replaced with one that the stem can produce. Constructed-response items have no distractors, so Gate B checks that each response type the guide names is one a student could produce there.